**Lab exercise: read one federated token exchange by hand**

*Goal.* Learn what travels in each direction when a workload authenticates to the Claude API through Workload Identity Federation (WIF). In WIF, the workload presents an OIDC JWT from its identity provider and gets back a short-lived Anthropic access token. The call is `POST /v1/oauth/token`, and it uses the RFC 7523 `jwt-bearer` grant. Anthropic SDK users rarely write this request, because the SDK builds it from environment variables.

*Part 1: the request.* Mark each field of this JSON body as required or not.

```json
{
  "grant_type": "urn:ietf:params:oauth:grant-type:jwt-bearer",
  "assertion": "<OIDC JWT>",
  "federation_rule_id": "fdrl_...",
  "organization_id": "<UUID>",
  "workspace_id": "wrkspc_..."
}
```

*Answer.* `grant_type`, `assertion`, `federation_rule_id` and `organization_id` are mandatory in every request. `workspace_id` is mandatory only when the federation rule is enabled for all workspaces or for more than one.

*Part 2: the missing field.* The body has no `service_account_id`. Which account does the token act as?

*Answer.* It acts as the target service account of the rule named in `federation_rule_id`. The field is optional and cannot select another account. A caller who sends it must send the `svac_...` ID of that same target.

*Part 3: the response.* Name the four fields of the reply, which follows RFC 6749 §5.1.

*Answer.*

| Field | Type | Meaning |
| --- | --- | --- |
| `access_token` | string | The token, prefixed `sk-ant-oat01-` |
| `token_type` | string | Always `Bearer` |
| `expires_in` | integer | Seconds left before expiry |
| `scope` | string | OAuth scope that the matched rule grants |

*Part 4: using it.* Send the token in the header `Authorization: Bearer <token>`.